Having Claude fill out a form, click through pages, or navigate in a browser does not require leaving the Claude desktop app or changing windows. The user enables a connector that comes with the app, and can do so in any conversation. That connector is Claude in Chrome, usable as soon as it has been switched on.